**Q: We set a custom retention period a while back. I take it that covers everything members do in unified Claude and Cowork?**

Not everything. In the unified Claude experience for Claude Enterprise (Chat and Cowork merged), the conversation is the record: chat history, sharing, export, the Compliance API, and your data retention setting all work from it. Conversations, and the cloud sessions started in them, follow member deletion or your custom retention setting, which has a 30-day minimum. Four things fall outside custom retention:

- standalone Cowork cloud sessions
- scheduled task runs
- Cowork history stored on a member's computer
- memory of members who have left your organization